The tabular-review skill's Excel Output Spec (corporate-legal plugin, anthropics/claude-for-legal) includes three layout prohibitions for Claude. Quotes must not be truncated to fit a cell; Claude should wrap the text or put the full quote in the comment. Cells in the data region must not be merged, since lawyers will sort and filter. The table must not be written without the `_schema` and `_summary` sheets, because that self-documentation is what makes the file trustworthy.